**Review Checklist for a Spreadsheet Made with the xlsx Skill**

The xlsx skill in the `excel-demo` folder of anthropics/claude-agent-sdk-demos instructs Claude on creating and editing Excel files with pandas and openpyxl. A reviewer can hold the work against the skill's own rules.

**Positions**
- [ ] Two or three sample references were tested before the full model was built.
- [ ] Column numbers map to the right letters; column 64 is BL, not BK.
- [ ] Row offsets account for Excel's 1-indexed rows, where DataFrame row 5 lands on Excel row 6.
- [ ] openpyxl indices are treated as 1-based, with row=1, column=1 meaning A1.

**Data lookups**
- [ ] Null values were checked with `pd.notna()`.
- [ ] Columns 50 and beyond were examined, since fiscal-year data is often there.
- [ ] Every match was searched for, not only the first.

**Formulas**
- [ ] Each formula was tried on 2-3 cells before wider use.
- [ ] All referenced cells exist, and cross-sheet references use the form `Sheet1!A1`.
- [ ] Denominators were checked before dividing.
- [ ] Zero, negative and very large values were tested.

**Python code**
- [ ] Large files opened in openpyxl use `read_only=True` for reading or `write_only=True` for writing.
- [ ] The code is minimal and concise, free of unnecessary comments and print statements, verbose variable names and redundant operations.

**Workbook documentation**
- [ ] Cells with complex formulas or important assumptions have comments.
- [ ] Hardcoded values have documented data sources.
- [ ] Key calculations and model sections have notes.